What turns a memory store and a set of past session transcripts into a new, reorganized memory store? Claude Managed Agents has a job for exactly that transformation. The store it reads is one of the text-document collections that agents use to keep information between sessions, and the transcripts come from sessions that ran earlier. What comes out is written as a new store. The feature's name is Dreams.